**How do I point Claude Code Desktop's simulator pane at a different device? And can I stop the stream without killing the simulator?**

Click the device's name at the top of the iOS Simulator pane (public beta, macOS) for both. To switch, select another device from the list, which shows each simulator's OS version and whether it's booted.

To stop streaming, select **Detach simulator**. That leaves the device running and returns the pane to its **Attach simulator** state. A detached device doesn't necessarily run forever, though: Claude Code Desktop shuts down a simulator that it booted 10 minutes after you detach the device from its pane.